**Q: Under Enterprise Frontier Safeguards, who handles Safety Cases: us as the platform, or the customer?**

Whoever holds the customer's storage bucket does the review. There are two arrangements under Enterprise Frontier Safeguards (EFS):

- **Your platform holds the bucket.** Your own team reviews that customer's Safety Cases.
- **The customer holds the bucket.** They review their Safety Cases themselves, and your platform isn't able to respond to them.

The second arrangement doesn't remove you from the picture. Your platform remains the contact for its customers on Safety Cases, including customers who do their own reviews, so be ready for their questions even about cases you can't respond to yourself.